**The Verification Portal shows our account as Linked, yet the Anthropic program I wanted isn't active. Wasn't linking supposed to switch it on?**

Linking alone doesn't do that. A linked cloud account covers the platforms inside that particular AWS account, Google Cloud project, or Azure subscription, and coverage isn't approval. Check three things:

- **Approval:** your organization needs approval for each Anthropic program.
- **Availability:** the platform must offer the program. A link can't make it work on a platform that doesn't.
- **Access levels:** some programs have levels that you turn on per account. For the Cyber Verification Program, that applies to each linked AWS account or Google Cloud project, under **Access on linked accounts** on the program's page, and a change can take some time to reach the account.